Underneath Claude for Foundation Models sits the Messages API, and the Claude API reference is where that API is documented. The Swift package, which is in beta, presents Claude to Apple's Foundation Models framework as a server-side language model. It surfaces the Messages API capabilities that Apple's provider protocol can express and is not a general-purpose client for the Messages API.